**Never touched `thinking.display`. Is the default fine if I want to measure how long Claude Fable 5.2 goes without updating the user?**

No, the default will give you a misleading count. It is `"omitted"`, and at that setting every `thinking` block comes back empty. Claude Fable 5.2 returns the updates it writes between tool calls as progress-update `thinking` blocks, so a step where the model did report progress looks the same as a step where it said nothing.

A silent step is a tool-calling step with neither a `text` block nor a `thinking` block with text in it. To tell those apart, set `display` to `"updates"` (beta, `thinking-display-updates-2026-08-18` header), which returns a short summary of each update, or to `"summarized"`, which returns the updates along with summarized reasoning.